**How to report progress on a long-running MCP request**

When a Model Context Protocol (MCP) request takes a long time, the side doing the work can keep the receiver informed with `notifications/progress`. In specification version 2026-07-28 this message is called `ProgressNotification`. It travels out of band, apart from the request's response, and it must contain `params` of type `ProgressNotificationParams`.

1. **Reuse the token from the request.** Set `progressToken` to the progress token that was given in the initial request. The receiver relies on this value to match the update to the request that is underway. The field is required and has the type `ProgressToken`.
2. **Send the amount done so far.** The numeric `progress` field is also required. Raise it each time more work is finished, even when you don't know how much remains.
3. **Add `total` when you know it.** This optional number states how many items there are to process, or how much progress is required overall.
4. **Describe the current step if that helps.** The optional `message` string says what is happening now.
5. **Attach `_meta` only when needed.** It is optional and takes a `NotificationMetaObject`.

A complete update at the halfway point looks like this:

```json
{
  "jsonrpc": "2.0",
  "method": "notifications/progress",
  "params": {
    "progressToken": "oivaizmir",
    "progress": 50,
    "total": 100,
    "message": "Reticulating splines..."
  }
}
```

If the size of the job were unknown, the same message could drop `total` and still be valid, and each later update should carry a higher `progress` than 50.